A Claude Tag workspace's guest policy, the setting for what Claude does in a channel while a Slack guest is present, is decided by the nearest settings level that sets it. To learn which level supplied the value, a Terraform configuration can read the origin reported for each workspace. That origin has six read-only nested attributes: `default`, `slack_channel`, `slack_default`, `slack_grid_channel`, `slack_parent_channel` and `slack_workspace`. The Anthropic Terraform provider (public beta) exposes them in its `anthropic_beta_claude_tag_slack_workspaces` data source, under `items.sources.guest_policy`.